**Strict tool use follows the schema, so generate it from the validator**

Strict tool use (`strict: true` in the Messages API) makes Claude's tool input match the tool's schema and nothing more. It has no knowledge of the validator, the backend code that checks each tool call. A handwritten schema tends to drift from that code. If the schema calls a license number a plain string while the validator demands PE- and five digits, "PE 46196" passes the first and fails the second. The recommended practice is to write the rules once, in the validator, and generate the schema from it. That validator is usually a Pydantic class in Python or Zod in TypeScript.